Deletion protection on an Anthropic Terraform provider resource has to be lifted in a dedicated apply before the resource can be destroyed or replaced. Make this the only change, and apply it:

```hcl
deletion_protection = false
```

The destroy or replacement follows as a separate step. When the resource was replaced, put protection back on with one more apply:

```hcl
deletion_protection = true
```